Priya, a platform engineer at an online retailer, limited Claude Code to two approved plugin marketplaces. She then watched a contractor start a session with a plugin from a folder on his laptop, and its code ran.

This is expected. A mod is a plugin that runs code inside Claude Code, and a marketplace allowlist alone still lets users load mods from any directory with `--plugin-dir`, in addition to the allowed marketplaces. A mod that Claude writes during a session loads only when the allowlist includes `skills-dir`.

To narrow loading to the allowed marketplaces, Priya adds this to managed settings alongside the allowlist:

```json
{
  "disableSideloadFlags": true
}
```

Even then, a plugin synced from claude.ai can bring in a mod. So can a skills-directory plugin, unless the allowlist leaves out `skills-dir`.